**Can I give the Rivet chatbot client and the Team Chat client the same port number to keep my deployment config shorter?**

The multi-client pattern in the Zoom plugin's rivet-sdk skill advises against that. Its operational notes say: "Keep ports unique and explicit in documentation and deployment configs." The `ChatbotClient` and the `TeamChatClient` should therefore have different port numbers, and both numbers should be written out in your docs and in your deployment configuration. The example itself keeps them apart through two environment variables, `RIVET_CHATBOT_PORT` (default 4001) and `RIVET_TEAMCHAT_PORT` (default 4002).